**Access request: keys and scopes for a staged plugin launch**

*To: organization administrators. Re: Enterprise Admin API key for a Plugins API rollout (Claude Enterprise).*

We created an organization-owned plugin through the API and chose its served version. Nobody can use it yet, which is expected: serving a version does not make a plugin available. The plugin inherited its marketplace's default installation setting, and since no one has set that default, it is `not_available`. We want to open it to one pilot group first.

| Step | Call | Scope |
| --- | --- | --- |
| Find the pilot group's ID | `GET /v1/organizations/rbac_groups` | `read:rbac_groups` |
| Give the group its own setting, such as `auto_install` | `POST /v1/organizations/plugins/{plugin_id}/installation_settings/{target}` | `write:plugins` |
| Set the organization-wide value when the pilot ends | `POST` to the same endpoint, for the organization | `write:plugins` |
| Remove the group's setting | `DELETE /v1/organizations/plugins/{plugin_id}/installation_settings/{target}` | `write:plugins` |

For the two group calls, `{target}` is the group's `rbac_group_` ID. During the pilot the organization-wide value remains `not_available`, so the group's members are the only ones who receive the plugin. At the end, the order is organization value first, group removal second, after which the group follows the organization again.

**Where the key must be created.** Our enterprise has several linked organizations, and `write:plugins` acts only on the organization in which its key was created. Either arrangement works:

- One key, created in the organization that holds the plugin, carrying both `read:rbac_groups` and `write:plugins`.
- A key with `read:rbac_groups` for the lookup, plus a second key created in the plugin's organization for the setting changes.

A `write:plugins` key from a sibling organization cannot change this plugin's settings.